**We have loads of unused standard quota on the Claude API. Surely fast mode requests can spill over into it?**

Fast mode doesn't draw on that quota. Requests sent with `speed: "fast"` have their own rate limits, separate from the standard ones, and this holds for every model that has fast mode. Exceed a fast mode rate limit and the API returns a 429 error with a `retry-after` header. Ramp limits, which cap how quickly token usage on a model can grow, are split the same way: fast mode usage has its own, apart from those for standard-speed usage of the same model. Note also that fast mode is not available on Claude Platform on AWS.